The Claude Financial Data Analyst quickstart helps with three kinds of financial analysis task. Data extraction and analysis covers uploading financial documents, extracting key metrics, and analyzing trends and patterns. Visualization creation covers generating charts from data, customizing them, and comparing multiple metrics. Interactive analysis covers asking questions about the data, requesting specific visualizations, and getting detailed explanations.